In the partner-built Zoom plugin for Claude, the "Native Meeting SDK Multi-Platform Delivery" use case sets out a five-step typical flow for shipping an embedded Zoom meeting capability on Android, iOS, macOS and Unreal. Its first step reads: "Standardize server-side signing and role policy once." Signing and role policy are settled a single time for all platforms, ahead of the per-platform validation that comes next.